**Sorting Claude Code errors seen through a Claude apps gateway**

Errors on a Claude apps gateway session in Claude Code do not all share one category. A rejection for prompt length, shown as `capability_rejected: prompt_too_long`, counts as a request error. A rejected request (`upstream rejected the request`), an oversized one (`request too large for this upstream`), a rate limit (`upstream rate limit exceeded`) and a failure of every upstream (`all upstreams failed (N attempted)`) are known as upstream error messages.